# Decision guide: which severity does a finding get under audit-xls?

Anthropic's audit-xls skill, found in the earnings-reviewer plugin of the anthropics/financial-services repository on GitHub, has Claude grade spreadsheet audit findings as Critical, Warning or Info. The questions below sort a finding into one of the three.

**Is the output wrong?**
Grade it Critical. The skill's cases are an unbalanced balance sheet, a formula that is broken, and cash that fails to tie. Among these, the balance sheet takes priority in a financial model. The skill says to check it first, since an imbalance makes everything downstream suspect.

**Is it risky?**
Grade it Warning. Hardcodes belong here, along with inconsistent formulas and edge-case failures. The skill's edge cases include a model that breaks at 0% or negative growth, or at negative EBITDA. Hardcodes also get particular attention during the audit itself: the skill ranks hardcoded overrides as the number one source of silent bugs and tells Claude to hunt for them aggressively.

**Is it a matter of style or best practice?**
Grade it Info. Color coding, layout and naming are the skill's examples. For color, its structural review asks whether blue for inputs, black for formulas and green for links, or whatever convention the model uses, is applied consistently.

| Severity | Meaning | Examples from the skill |
|---|---|---|
| Critical | Wrong output | BS doesn't balance, formula broken, cash doesn't tie |
| Warning | Risky | Hardcodes, inconsistent formulas, edge-case failures |
| Info | Style/best practice | Color coding, layout, naming |